**Double-clicked button made two enrollment links. Which one is live?**

*Our UI fired the Claude API call twice for the same user profile and we got two different URLs. I assume the second replaced the first?*

Both are live. Each call that creates a Verification Portal enrollment link returns a fresh link, and creating one doesn't cancel earlier ones. The first URL stays usable until its own `expires_at` time.

There is one remedy for an expired link: create a new one. If a link expires before an admin or owner of the end customer's Anthropic organization opens it and logs in, the portal shows **This invitation has expired** and tells them to ask you for another. Make it easy for customers to request a replacement from your product.